**How far to trust Purview labels in the Compliance API**

When a document is uploaded to a Claude project, the Compliance API can report the Microsoft Purview sensitivity labels of the file its text came from. That information is read from unsigned text within the file, which makes it suitable for triggering alerts but not for establishing the file's classification. An organization with a customer-managed key should also know that these values fall outside that key's encryption. The answer takes one of the forms `Found`, `NotApplicable`, `Unreadable`, `NotChecked` or null, and it is delivered in `purview_sensitivity_labels` on the `claude_project_document_uploaded` activity.